Small-change fixes resolve many findings from an eval audit, the soundness review of an eval used to compare models, prompts or configurations on the Claude Platform. Typical examples are adding a `status` field, pinning a seed, normalising before comparing, randomising A/B, and re-drawing the split between train and test cases. Where a finding needs only a change of this size, the auditor offers a fix and makes it, going beyond merely flagging the issue in the report.